A security review of an agent's order-lookup tool might ask two things: what can the tool touch, and which secrets sit on the machine that runs it? In Claude Managed Agents (beta), the tool's reach can be capped at the services, credentials and egress you set up for your sandbox, and the machine needs no Claude API key, since an environment key is enough to post results (Google Cloud credentials fill that role on Claude Models on Google Cloud, Anthropic managed). Both properties come from serving it as a custom tool from the self-hosted sandbox worker.